A market-research startup lets customers launch long competitor-analysis runs. To stop any single run from costing too much, the backend adds up usage in a loop and cancels the run by hand at $25.

Claude Managed Agents (beta) has this built in. The CreateSession request, which starts one run of a stored agent, takes an optional `budget` field: a hard dollar cap on the session's list-priced spend.

```json
{
  "agent": "agent_abc123",
  "environment_id": "env_abc123",
  "budget": {
    "type": "limit",
    "max_list_cost": { "amount": "2500", "currency": "USD" }
  }
}
```

The `amount` is an integer string in minor units, which means cents. `"2500"` is $25.00 and `"500"` is $5, while `"25"` would cap the run at 25 cents. `USD` is the only currency. The cap has to be in the creation request, because it cannot be added to a session afterward.